**My company and our client each have their own Anthropic organization and send Claude the same long prompt. Can my request warm the cache for theirs?**

It can't. Prompt cache entries on the Claude API are never shared across organizations, even when the prompts are identical, so each organization writes and reads its own entries. On some platforms the boundary is tighter still, with caches also isolated by workspace within an organization. Inside that boundary, access depends on the prompt matching. The cache key is a cryptographic hash of the prompt up to the cache control point, the spot set by `cache_control`, which means only requests with identical prompts can access a specific cache entry.